Quillit, the qualitative research product that Civicom developed for market researchers, implemented its MVP (minimum viable product) with Claude in 3 months, according to Anthropic's case study. The case study also gives the pace of development beyond that first version: new features are added to Quillit every 1-2 months.